**Q: When the Playground plugin for Claude builds me a playground, does it start out blank, with a refresh needed every time I change a setting?**

Neither is the case. Each playground, the single-file interactive HTML explorer that the Playground plugin generates, ships with sensible defaults and with 3–5 named presets, so you have starting points before you set anything yourself. The live preview updates instantly as you adjust the controls. Every playground also comes with a dark theme. According to the plugin's Claude marketplace listing, these four things (the dark theme, the defaults, the 3–5 named presets and the instant preview updates) are included in each playground it makes.